A startup founder is about to ask which of two queueing systems his product should use. He hasn't thought to mention that a launch date is close or how much traffic he expects, because both seem obvious to him.

The first tip in the `/architecture` skill of Anthropic's Engineering plugin is to state constraints upfront. Its examples are "We need to ship in 2 weeks" and "Must handle 10K rps". The skill's reason is that a constraint of this kind shapes the answer. So the founder should put his limits in the request itself:

```
/architecture Should we use Kafka or SQS for our event bus? We need to ship in 2 weeks. Must handle 10K rps.
```

The deadline and the load figure are now part of the question from the start.